What should a retry do when the credit token from a Claude refusal doesn't work: fail, or answer without the discount? The Messages API lets you pick per request. Sending the token as a plain string selects failure, and the API responds with a 400 error; this is the default. Sending the following object selects an answer billed at the regular price:

```python
{"token": token, "mode": "best_effort"}
```

Both values go in the same place, the `fallback_credit_token` parameter of the fallback credit beta (`fallback-credit-2026-07-01`).